**When a seat tier can't be selected**

An owner assigning a seat tier in Claude for Government may find that a tier is visible but not selectable. One reason is that the tier has run out of remaining seats, which the **Seat tier** dropdown shows by marking it **(at capacity)**. The other is that the organization has to be given seats on that tier before anyone can be placed there, and tiers in that state are grouped under **No seats in this organization**.